A contractor named Tomasz is writing a small status script on the machine that hosts his client's self-hosted environment. The environment key is already on hand, so he uses it to look up a job, and the request is refused. He then tries the `secret` value that belongs to the job, with the same result.

Neither credential works for this call. The Claude API's beta Get Work Item endpoint, `GET /v1/environments/{environment_id}/work/{work_id}`, which fetches one unit of work in a self-hosted environment, accepts a Claude API key and rejects both the environment key and the work item's `secret`. Tomasz should send `Authorization: Bearer $ANTHROPIC_API_KEY`.

If his client ran on Claude Platform on AWS or Claude Models on Google Cloud (Anthropic managed), he would authenticate with that platform's credentials instead of a Claude API key.